Getting students past automation and into genuine augmentation is a goal that Claude Academy's Teaching AI Fluency course sets for instructors. The course ties this goal to one of its two loops, the one concerned with sustained, iterative interaction between a human and an AI. Helping students make that move is what it means, in the course's terms, to teach the Description-Discernment loop.